**Beta user profiles in Anthropic C# SDK 13.18.0**

The beta user profiles resource changed shape in version 13.18.0 of the Anthropic C# SDK (2026-12-07). It stopped sending a beta value by default and took on the fields of the generally available resource, plus `policy_attestations`. The enrollment URL method stayed. Additions included eligibility list methods (list, retrieve and download) with typed errors, the fields `programs`, `enforcement_status` and `enforcement_actions`, and a filter on enforcement status when listing.